A startup founder has a working test suite for her document summarizer and has to tell her cofounder which model setup to pay for. A table of accuracy scores alone won't settle it, since cost and speed matter to them too.

In the `eval-audit-and-sweep` skill from Anthropic's "Picking the Right Model" workshop, the file `references/sweep.md` describes how to get that answer from any eval. It explains how to wrap the eval in a model x thinking x effort grid, where each cell is one combination of model, extended thinking setting and effort setting. Each cell is instrumented for pass rate, cost and latency. The output is three comparison plots plus a one-sentence recommendation, which gives the founder charts to show and a single line to bring to the conversation.